Conversations already in progress can be upgraded from `claude-fable-5` to `claude-fable-5-2` without losing their earlier reasoning. Rolling them back has a cost, though: the request succeeds, but whatever Claude Fable 5.2 reasoned in the meantime is dropped before the older model continues. The asymmetry comes from which model can read which thinking blocks. Claude Fable 5.2 reads those of Claude Fable 5, while Claude Fable 5 can't read those of Claude Fable 5.2.